# Troubleshooting the Claude Small Business plugin

These entries cover Claude's Small Business plugin, a bundle of skills (task instructions) and connectors for Pro, Max, Ultra, Team and Enterprise plans, used in Claude on the web or in the desktop app.

**Claude did a different job from the one I meant.**
When a request is written in plain words without a skill name, Claude chooses the skill. To override that choice, type `/` in the chat bar and pick the skill from the list.

**A paid invoice is listed as open.**
Stop and sort out the mismatch before anything goes out. Mismatches like this are what the pre-approval check is meant to catch: confirm one well-known customer's line against your books, and look through the list for anything that doesn't belong.

**An employee can't reach certain QuickBooks data through Claude.**
This is expected when that person's QuickBooks account can't see the data. Claude is limited to what the user's account in each tool is able to read, and the tool's existing permissions hold.

**A skill says it can't generate a design or stage a send.**
Features like these may need a higher plan tier in the connected tool. The plan in question is the one you hold with that tool. When something is unavailable, the skill tells you and offers a workaround.

**The output isn't how I like it.**
Any skill can be updated at any time. Tell Claude what should change, wait for it to show the updated version, and then save the plugin again.